Vani by Zoho, a plugin in the Claude marketplace, is presented in its listing as a way to build a Vani workspace by describing it. Once Vani is connected to Claude, the listing says, a user states what they need and their Space, meaning the workspace, "takes shape." The elements it names are diagrams, shapes, text, connectors, Kanban boards "and more." According to the listing, all of this happens without leaving the chat.